**If a model can't make sense of a thinking block I send, it'll reject the request, won't it? I was counting on that in my compaction tests.**

It won't. A Claude model that can't read a thinking block drops it and raises no error, so the absence of an error tells you little when the model is wrong for the test. To verify that thinking in turns kept after compaction (a Claude API beta) is still valid, choose a model that runs the prefix check, which compares returned thinking with the conversation, and use it for each step: the initial conversation, the compaction request and the follow-up. Claude Fable 5.1 is the first model that performs this check:

```python
MODEL = "claude-fable-5-1"
```

Pass that constant to every call.